After one secret leaks from a configuration file, a game studio's developer has to revoke it, and every agent that used it stops working at once. He wants to avoid repeating that afternoon.

Credential isolation, as Anthropic's Zero Trust for AI Agents guide defines it, ensures each agent instance has unique credentials. With shared credentials, a single theft grants attackers the combined access of every agent using that secret, and revoking it disrupts all of them. Per-agent credentials contain that damage and support granular access control and accurate incident investigation. The guide also addresses how the leak happened: credentials should never appear in code or configuration files. He should inject them at runtime from a secrets management system that logs access and supports emergency revocation.